"Can view" is the most limited access level for a shared Claude Design prototype. People with it open the design, click an element to read its size, spacing and colors, and press Play to run a clickable artboard, the frame that holds a single screen. They can't change anything. "Can comment" grants all of that and adds one ability: leaving comments on the elements they click.